**Q: Is it right that at Outtake another agent writes new tools for the Recon Agent, and people only review the outcome?**

That is how Anthropic's July 2026 article describes it. The Recon Agent, Outtake's cyber investigator built on Claude, may finish an investigation and report that it could have done better with a tool it didn't have. A separate coding agent then reads those suggestions, writes the new tool, and builds a test scenario to try it out. Only at the very end does a human judge whether the agent investigated better with that tool.

Jack Hayford, engineering lead for Outtake's agent platform, said: "We are the bottleneck, and when you build these long, complex agents, it's very important that the feedback loop be automated."